# Timeline: from buy list to closed month with the restock skill

This sequence traces one order through the restock skill of Anthropic's Small Business plugin and the commands it points to afterward.

**1. The buy list is approved.** The owner reviews the proposed items and quantities and accepts, trims or changes them. Nothing leaves the business yet, because the skill tells Claude that a yes to the list is not a yes to sending.

**2. Sending is approved.** A second decision covers the purchase order (PO) and the vendor email. Neither may go out without it. The skill's reasoning is that one of them spends money and the other spends goodwill.

**3. The order is staged.** A coded record is left waiting for the future bill to match against. No payment is made at this or any other point in restock, where POs are "staged, not paid."

**4. Next steps are offered.** Claude is told to suggest three at most and to leave out any that the owner has already turned down in the same session. The skill names these candidates:

- "pay the bills" (`/pay-the-bills`), the natural follow-on
- "cash forecast" (`cash-flow-snapshot`), which shows what the committed orders do to the next 60 days
- "close the month" (`/close-month`)

**5. The bills land.** Now `/pay-the-bills` applies. It runs the match, checks cash and holds the payment gate, and it is the command where paying for the order belongs.

**6. The period ends.** This is the moment the skill gives for `/close-month`.